**Architecture decision record: refreshing cached Claude Tag channel settings**

*Context.* Our admin console caches Slack channel settings read from the Claude Tag API (beta, Claude Enterprise organizations only). Each channel object has an `updated_at` field, spelled `updatedAt` in the Java and PHP SDKs and `UpdatedAt` in C# and Go. The first proposal was to treat that timestamp as a complete version number for the channel.

*Findings.*

1. The timestamp advances when a setting changes in any of three places: this API, claude.ai or Slack. It can also advance for a change that no response displays.
2. It can stay still while something relevant changes. Attaching a Claude Tag Bundle to the channel, or detaching one, doesn't move it by itself. On a channel shared across workspaces of an Enterprise Grid, it might not move when a person changes the reply mode.
3. Get Slack Channel returns stored values unless the request includes `include_inherited` (Java and PHP `includeInherited`, C# and Go `IncludeInherited`). In a stored-values read, an inherited setting is `null` in the JSON.

*Decision.* A later `updated_at` triggers a fresh read, and the console reports a change only when the settings in the two reads differ. Bundle attachments are tracked separately, by checking where each Bundle is attached. Channels shared across Grid workspaces are re-read on a schedule even when the timestamp looks the same. The "Claude on or off" indicator comes from reading what applies in the channel, never from interpreting a stored `null` as off.

*Consequences.* The console makes some reads that reveal no visible difference, and it maintains a second data path for Bundles.